# Questions and Answers: Running Fully Open in Claude Enterprise

**What does "Fully open" mean?**
It is a customization posture, meaning a rule for how members create and spread skills and plugins. Anyone builds, shares, and installs, and nothing gates the spread.

**Who is it for?**
It fits a small or high-trust organization whose members would sanity-check each other's work anyway, and where formal review would only slow them down.

**Does any vetting happen?**
Vetting is social rather than procedural. Colleagues check one another's work, and no approval step stands in the way.

**Which controls make up a posture?**
Four distribution controls decide how a skill moves through the organization:

- Owner provisioning, where an Owner uploads a skill for every member
- Skill sharing, from a member to specific colleagues
- Share with groups, from a member to an entire group
- Publishing, from a member to the organization library

**How are they set for Fully open?**
All sharing is on, and Publishing is set to "Open".

**What are the other Publishing values?**
Besides "Open", the choices are "Off" and "Requires review". The setting determines whether members can submit a skill or plugin to the organization library, from which it can reach the whole organization.

**We never touched Publishing. Are we already on "Open"?**
You can't assume so. When no one has picked a value, a default applies, and that default differs between organizations. Check which value yours has, then set "Open" if Fully open is the posture you want.